Whether a Unity project is a Zoom Video SDK custom session flow or a Meeting SDK integration is the question to settle first when running preflight checks. For Video SDK, UI and state should follow session events instead of meeting semantics, and on wrapper platforms the synchronization of the JS/native bridge has to be checked too. These points make up step 1, "Confirm Integration Surface," of the Video SDK Unity 5-Minute Preflight Runbook in the partner-built Zoom plugin for Claude.